**`/status`, `/sandbox` and `/chrome` in the Claude Code VS Code extension**

`/status`, `/sandbox` and `/chrome` each open a dialog that Claude Code 2.1.280 (September 22, 2026) added to the VS Code extension.

- `/status` opens Status, which shows the session's version, account, model and server details.
- `/sandbox` opens Sandbox, which covers the sandbox mode, the unsandboxed fallback and excluded commands.
- `/chrome` opens Claude in Chrome, with the extension status, the install, reconnect and permissions pages, and the enabled-by-default setting.

The Sandbox and Claude in Chrome dialogs can also be opened from the panel menu.